**The split-and-check stage for Claude's cited "field: value" lines**

The split-and-check stage follows line rebuilding when parsing cited extraction output from the Claude API. It skips lines lacking a colon, splits the rest at the first colon, trims both halves, and drops unrequested names such as a closing note. It ends by confirming a value and at least one citation per field, because the API guarantees neither. In this Python sketch, `lines` holds rebuilt lines with their text and citations:

```python
fields = ["grass_color", "sky_color"]
record = {}
for line in lines:
    if ":" not in line["text"]:
        continue
    name, value = (s.strip() for s in line["text"].split(":", 1))
    if name in fields:
        record[name] = (value, line["citations"])

incomplete = [f for f in fields if f not in record or not all(record[f])]
```